The text editor tool lets Claude view and modify text files in order to debug, fix and improve code. It makes a good partner for the bash tool in a Claude API application, because the two cover consecutive steps. Claude edits a file with the text editor tool, then uses the bash tool to request the command that runs that file, and the application executes the command in its own bash session.